If the last-checked time of your own bucket hasn't moved since yesterday under the Enterprise Frontier Safeguards beta, the day's test may have been inconclusive. Such an outcome leaves both the time and the status untouched, whether or not the bucket still works. The test in question is Anthropic's daily check, which covers buckets in use by a workspace and buckets marked **Draining** (formerly used, now unused). Anthropic also checks each bucket before a workspace uses it for the first time.